By hour three, a genealogy agent tracing one family through parish and census records is resending everything it has ever looked up. Most of those lookups were dead ends that it will never consult again, and each new step costs more than the last.

Two Claude API features manage this context lifecycle, meaning how long material stays in a conversation. Context editing clears stale tool results, such as the dead-end record searches. Automatic compaction, which has a threshold, stops a long agent loop from carrying its whole history forward.

These levers only pay on a session long enough to need them, so a quick two-lookup request gains little. If the developer chooses context editing, it should clear in a few large batches, because each clear costs a cache write.